**Q: Slack is in my `.mcp.json`. So legal-builder-hub setup will mark it with a check?**

Not on that basis alone. The `cold-start-interview` skill in `legal-builder-hub` (anthropics/claude-for-legal) calls a connector listed in `.mcp.json` *available*, and reserves *connected* for one that is actually responding. It tells Claude never to report ✓ from configuration alone. The three statuses are:

- **✓** connected (tested): a simple MCP tool call, such as a list or search, returned a successful response.
- **⚪** "configured but not verified": there was no way to test, so the report includes a one-line how-to for confirming it in your MCP settings.
- **✗** not found: the report names the manual fallback and explains how to connect.

Your Slack entry earns ✓ only after a successful test call.